**The description in a Claude Skill's `SKILL.md` is just a label for humans, right? I was going to leave it blank or put "PDF stuff."**

Blank isn't allowed, and "PDF stuff" leaves out what the field has to say. In an Agent Skill's YAML frontmatter, `description` is required and must cover two things: what the Skill does and when Claude should use it. It has to be non-empty, can run to 1,024 characters at most, and can't include XML tags. This one states the capability first and the occasions for use second:

```markdown
---
name: pdf-processing
description: Extract text and tables from PDF files, fill forms, merge documents. Use when working with PDF files or when the user mentions PDFs, forms, or document extraction.
---
```